The four slices of a ski resort's plugin safety chart add up to fewer plugins than the company has. Its developer groups Claude plugins by scan verdict and drops rows where the verdict is empty.

Those rows are expected in the Claude Enterprise Plugins API. A scan's verdict, `content_scan.assessment`, is set only when `content_scan.status` is `completed`. It is `null` while the scan is `processing`, and also when the scan is `errored`, meaning no result can be reported. A completed scan reads `pass` (nothing found), `warn` (a non-blocking finding, or a failed scan allowed in claude.ai), `fail` (a finding that blocks use), or `unknown` (no verdict).

This Python function, given a plugin's parsed JSON, puts every plugin in a slice:

```python
def chart_slice(plugin):
    scan = plugin["content_scan"]
    if scan is None:
        return "never scanned"
    if scan["status"] != "completed":
        return scan["status"]
    return scan["assessment"]
```